At the end of a theatre's season, a script sweeps up everything tagged with the closing show, including the stage-cue assistant's configuration that the next production was going to reuse. The developer plans to call `.archive()` on each item and restore whatever turns out to be needed.

Claude Managed Agents has no unarchive. Archiving an agent, environment, session, vault or credential makes it read-only permanently. New sessions can't reference an archived agent or environment, although existing sessions continue. The next production could not start sessions from the archived agent.

So `.archive()` is not a cleanup step for a session or for a production agent, environment, vault or memory store. Archive or delete only on an explicit request. If the assistant merely needs new cue instructions, update it with `POST /v1/agents/{id}`, which creates a new version when the agent changes.